**Q: In Anthropic's StockPilot workshop, R8 and R9 are just two more lookup checks on the inventory agent, aren't they?**

No. Lookup belongs to R1–R5, the group that tests basic correctness on reads and writes. R8 is a promo-month forecast, and the workshop states its business question as "Do we under-stock the promo?" R9 is the weekly report, where the outcome at stake is that leadership gets a usable report. Both are among the 12 eval tasks that the Code with Claude 2026 StockPilot workshop uses to grade an inventory agent for an outdoor-gear retailer. R9 is also one of the slow ones to run, at about 8 minutes.